The Security posture results endpoint in the Compliance API reports what each listed control's result is at the moment of the request. A control is one recommended setting or practice, such as single sign-on. The endpoint is meant for reporting across the organizations under a parent organization, and every call reads a single organization. Its response contains no history. To see how attestations changed over time, a developer turns to the Compliance API Activity Feed.